**I edited `compose.config.yaml`. Was that the wrong file?**

*My self-hosted Claude Managed Agents stack runs with `docker-compose.oidc.yml` so that I can try the console. I changed a server setting in `compose.config.yaml`, and now I doubt myself.*

Yes, that is the wrong file for this stack. When the Compose stack runs with the release's mock sign-in provider, server settings belong in `compose.config.oidc.yaml`. Make your change there, and then restart the server container:

```bash
docker compose restart cma-server
```

Run the restart in a terminal where `COMPOSE_FILE` is exported as `docker-compose.yml:docker-compose.oidc.yml`, because that export lasts for one terminal only. The mock provider hands an administrator's token to anyone who reaches it, so use this stack with throwaway data.